**Q: Claude Code is current, `OTEL_RESOURCE_INCLUDE_HOST=1` is in user settings, fresh session. `host.name` and `host.id` still absent. Exporter problem?**

It can be. Two exporter-side mistakes make these attributes, available on Claude Code v2.1.326 or later, go missing.

First, see whether `console` appears in `OTEL_METRICS_EXPORTER`, `OTEL_LOGS_EXPORTER`, or `OTEL_TRACES_EXPORTER`. Listing it in any one of the three is enough to cause the problem. Remove it from all of them, and your other exporters receive the attributes.

Second, every per-signal endpoint variable must hold a URL. A bare address like `10.0.0.1:4317` in a variable such as `OTEL_EXPORTER_OTLP_METRICS_ENDPOINT` doesn't qualify, so add the scheme:

```bash
export OTEL_EXPORTER_OTLP_METRICS_ENDPOINT=http://10.0.0.1:4317
```